**Why do I only get 20 tunnel certificates back?**

*Hi all! I'm listing the certificates on a tunnel through the Claude API, and each response stops at 20 even though I know there are more. Can I pull a bigger batch at once, and how big can it go?*

Twenty is the default page size. On the List Tunnel Certificates endpoint, `GET /v1/tunnels/{tunnel_id}/certificates`, the optional `limit` query parameter sets the maximum number of certificates returned per page. It defaults to 20 and can go up to 1000, so `limit=1000` requests the largest page allowed.

Anything beyond one page is fetched by passing the response's `next_page` cursor as the `page` parameter. The endpoint is in the research-preview Tunnels API, which requires `anthropic-beta: mcp-tunnels-2026-06-22` and may change without a deprecation period.